**Q: Engineers and regular staff will use the same self-hosted Claude Managed Agents deployment. How do I keep those callers apart without handing out the main key?**

Turn on single sign-on, map your groups to the `developer` or `user` role, and keep the server API key for administrators. That key reaches every environment in the deployment.

Know the limit of this setup. Roles restrict only the requests that a caller makes with their own token. Code that an agent runs can call the server with any credential that its sandbox holds, so a role doesn't constrain that code. Every caller with a role can also run sessions in every environment, so callers at different trust levels need separate deployments.